Before undoing an upgrade of self-hosted Claude Managed Agents, ask whether the agent token signing key was changed or leaked since the old release ran. That release boots from its own values files or Compose directory, and any earlier key held or named there must first give way to the current key and its files. In that situation a stale list could republish a leaked agent identity key, so align `published_key_files` with the settings in use.